Three breweries show blanks or switched-off values in the Rust status job of a batch-planning tool, and the developer can't tell which ones need attention.

The deciding question is whether the company, which offers Enterprise Frontier Safeguards (EFS), removed the customer's eligibility mark. On the first brewery's user profile, `programs.efs` is `None` (also `None` in Python; `null` generally, `nil` in Ruby, `Optional.empty()` in Java), and the mark was removed, so this is expected. The second brewery shows the same empty value with no removal, which calls for the troubleshooting procedure "A customer has no status." For the third, a feature the tool relies on is `inactive` although the mark wasn't removed, so the company asks its Anthropic account team. Had the third brewery been getting zero data retention (ZDR) instead of EFS, the rules for stopping ZDR would apply.